**Can Claude create and delete Sprites itself through the plugin, or only look at existing ones?**

It can do both. The MCP server behind the Sprites plugin in the Claude marketplace provides three tools for the lifecycle of a sprite: `create_sprite`, `destroy_sprite` and `list_sprites`. As the names indicate, they create a sprite, destroy one, and list the sprites you have. A sprite is what the listing calls a persistent Linux computer, a hardware-isolated environment for running arbitrary code. Note the naming: these three put the verb first, and `list_sprites` is plural, whereas tools such as `checkpoint_create` and `service_list` put the noun first.